**I'm setting up Claude Code for our team. One colleague uses a screen reader, we want a startup notice, and people dislike the recap after stepping away. Can all three go in the project settings?**

Two of them can. `companyAnnouncements` shows your organization's announcements at startup, and `awaySummaryEnabled` is the key for turning off the session recap shown when you come back to the terminal. Both are allowed in any settings file, including the project's `.claude/settings.json`.

The accessibility key is the exception. `axScreenReader` renders screen-reader friendly output, and it goes only in user or managed settings. Your colleague can add it to `~/.claude/settings.json`, or your organization can deploy it through managed settings.